Each `pause_turn` response from the Claude API, meaning a response where the server-side tool loop paused mid-turn, belongs in the `messages` array of later requests, in the order received. A continuation response holds only new content and does not repeat what came before. A request that omits an earlier paused response loses that work, and it can return a 400 error.